Devon designs the waiting screen for a virtual fitness class. He has to decide what that screen shows once the app has tested a member's camera, microphone and connection, and how many different states to draw.

The Zoom Probe SDK produces two kinds of output, according to the probe-sdk skill in the Zoom plugin for Claude: a diagnostic stats stream and a final report. Those outputs feed a UI gating decision, meaning the interface's choice about whether the person proceeds. The decision has three outcomes:

```text
-> Diagnostic stats stream + final report
-> UI gating decision (allow join / warn / block)
```

So Devon draws three end states: one that lets the member join, one that warns them, and one that blocks entry. The live stats arrive as the comprehensive diagnostics run, and the final report payload is what the app waits for.